The S&P Global plugin's `earnings-preview-single` skill requires each chart helper call in the HTML report to sit in its own `<script>` tag, wrapped in a try-catch block. A caught error is logged with `console.error`. The arrangement ensures that a bug in one chart does not prevent the other charts from rendering. The skill's example for Figure 1 is:

```html
<script>
try {
  createRevEpsChart('chart-rev-eps', [...], [...], [...], 'Revenue ($B)');
} catch(e) { console.error('Figure 1 error:', e); }
</script>
```